The customer experience lead at a meal delivery company wants a weekly review tool: browse customer interactions in Zoom Contact Center, open one, see its events, and read the survey attached to it. An engineer has to pick the permissions.

Zoom Contact Center's API calls such a record an engagement. The partner-built Zoom plugin in Anthropic's knowledge-work-plugins repository lists the OAuth scope (permission string) for each endpoint in `skills/oauth/references/granular-scopes.md`. One scope, `contact_center:read:engagement:admin`, covers getting an engagement, its events and its survey. Listing engagements takes a different one, `contact_center:read:list_engagements:admin`, so the review tool requests both.

If the tool later starts engagements, it will need `contact_center:write:engagement:admin`, and updating an engagement will need `contact_center:update:engagement:admin`.